**`None`, `null` and `nil` as a fallback entry's `speed`**

`None`, `null` and `nil` are the values that the Claude Python, TypeScript and Ruby SDKs accept directly for a null `speed` on a fallback entry, the item naming a model to try after a refusal.

```python
{"model": model, "speed": None}
```

```typescript
{ model, speed: null }
```

```ruby
{model: model, speed: nil}
```

In client-side fallback, null removes `speed` from the retry. In server-side fallback, it means standard speed with the `server-side-fallback-2026-07-01` beta and counts as unset with `server-side-fallback-2026-06-01`.